Before removing an older Opus entry from her company's model list, Yuki, a platform engineer, assumed that every chat using it would land on a model in the same region. Claude Desktop on third-party (3P) doesn't guarantee that.

In Claude Desktop 20.10192.0 or later, work whose model is no longer in `inferenceModels` continues on another listed model, and the user isn't asked first. When choosing the replacement, the app prefers an ID with the same region or route parts, meaning the text around the model's name, such as `eu.anthropic.`. That is a preference only. Claude Desktop can also pick an ID whose parts match those of the first entry in the list. If Yuki removes an `eu.anthropic.` model and her first entry starts with `us.anthropic.`, the work can move to a `us.anthropic.` ID. She should check the first entry's ID before she deletes anything.